**How to deploy the merchant agent from anthropics/commerce-agents**

The merchant agent in Anthropic's anthropics/commerce-agents repository is a Claude-based agent that staff use to run a store's back office. Its shared logic is the Python package `merchant_agent`, found in `merchant-agent/core`. Deploying it takes one implementation and one configuration object, and everything else in the package is consumed as is.

1. **Implement the main methods of `MerchantBackend`.** The interface is in `backend.py`. It has 8 reads and 5 `stage_*` methods, plus `get_pending_changes`, `apply_change` and `discard_change`.

2. **Decide on the optional methods.** Three methods can be left out: `execute_analysis_query`, `get_analysis_schema` and `get_merchant_context`.

3. **Read `docs/backends.md` for the harder cases.** That document covers listings with variants and what to return for a figure that the platform cannot supply. A family listing has `options` and `variants`, and each variant carries `option_values` and `variant_of`. Because of the options hold in `gates.py`, a family listing is priced and restocked per variant.

4. **Construct a `MerchantAgentConfig`.** The class is defined in `config.py`. It holds the analysis settings and budgets, the `enable_*` system switches, the guardrail limits, approval, `stage_shows_preview` and the grounding lexicons.

One boundary applies throughout. In the repository, every merchant write is staged until a person approves it, and business rules, authorization and compliance belong to the deployment.